Git shows a clean history for a ferry operator's timetable job on Claude Managed Agents, yet the sync command declines to touch it.

When `ant apply`, the Anthropic CLI command that syncs resource files, refuses a deployment nobody edited, the CLI version separates two causes:

```sh
ant --version
```

Some versions before 2.18.0 read the `async_tools` field in the deployment's response as an edit. Updating `ant` to 2.18.0 or later fixes that.

From 2.18.0, `ant apply` refuses a deployment that was paused or unpaused since its last apply. This includes one that the server paused after a failed run. That apply needs `--force`:

```sh
ant apply --force deployments/nightly.md
```

Each time, the owner first checks that nobody made other changes to the resources. A coding agent adds the flag only once the user has checked and says go ahead.